**Troubleshooting: my Managed Agents deployment should have fired, but no session appeared**

*Applies to:* scheduled deployments in Claude Managed Agents (beta header `managed-agents-2026-04-01`), which start agent sessions on a cron schedule.

*Where to look.* Each trigger attempt, whether it came from the schedule or from a manual call, is logged as a `deployment_run` record with a `drun_` ID. A successful attempt's record contains the new `session_id`. A failed attempt's record contains an `error.type` instead.

*Step 1: list only the failures.*

```
GET /v1/deployment_runs?deployment_id=...&has_error=true
```

This is ListDeploymentRuns. Its results are paginated, so read past the first page if the failure you are hunting is not there. Remove `has_error=true` to see all runs of the deployment.

*Step 2: read `error.type`.* Values you may see include:

- `environment_archived_error`
- `agent_archived_error`
- `vault_not_found_error`
- `session_rate_limited_error`

These four are examples, so code that branches on the field should have a default case. The first one fits a rule about environments: once an environment is archived, new sessions cannot reference it.

*Step 3: open one run.* `GET /v1/deployment_runs/{deployment_run_id}` (GetDeploymentRun) returns a single record. If you learned of the run through a `deployment_run.*` webhook event, the ID to pass is in `data.deployment_run_id`.

*If the full list shows nothing at the expected time,* check whether the deployment was paused. Pausing with `POST /v1/deployments/{deployment_id}/pause` suppresses scheduled triggers. It still permits manual runs, so recent manual records can exist alongside a silent schedule, and the pause can be reversed.